**I'm filling in our migration calendar and have two rows left: Claude Opus 4 and Claude Sonnet 4. Separate deadlines, or the same one?**

They shared a deadline. Anthropic announced the deprecation of both models on April 14, 2026 and scheduled their retirement on the Claude API for June 15, 2026. The recommended replacements differed:

- Claude Opus 4 (`claude-opus-4-20250514`): migrate to Claude Opus 4.8.
- Claude Sonnet 4 (`claude-sonnet-4-20250514`): migrate to Claude Sonnet 4.6.

Check the version numbers as you enter them, since the Opus target was 4.8 while the Sonnet target was 4.6. The June 15, 2026 date was given for the Claude API.